The advisor tool restricts which models can serve as advisors when it is used with Claude Sonnet 5.5. It rejects three of them: Claude Opus 4.8, Claude Opus 4.7, and Claude Sonnet 5. This restriction is among the changes that can break code written for Claude Sonnet 5 once it targets `claude-sonnet-5-5`.